Hiro runs a Model Context Protocol (MCP) server that simulates building energy use for architects. When a client asks to stop a simulation, his handler writes a log line, lets the job finish anyway, keeps its large working data in memory, and finally returns the result.

MCP version 2026-07-28 asks more of a server that receives a cancellation notification, the `notifications/cancelled` message whose `requestId` names the request to terminate. The server SHOULD stop processing the cancelled request, SHOULD free the resources associated with it, and SHOULD refrain from sending a response for it.

Hiro rewrites the handler to look up the simulation by request ID, halt it, release its memory and return nothing for that request. A server MAY still ignore the notification when the request is unknown, already completed or cannot be cancelled.